Claude Fable and Claude Mythos models all provide a 1M-token context window and 128K tokens of max output. Mythos models have limited availability, open only to organizations verified through Anthropic's verification programs, and each is priced like its Fable counterpart. Mythos 5.2 and Fable 5.2 cost $8 input and $40 output per million tokens. Mythos 5.1, Mythos 5, Fable 5.1 and Fable 5 cost $10 input and $50 output.